The Litigation Legal plugin's Claude marketplace listing shows seven items under "What's included." Six of them are brief-section-drafter, chronology, claim-chart, cold-start-interview, customize and demand-draft. The seventh, docket-watcher, is described as a scheduled agent that watches court dockets for matters in the active portfolio.